**I'm new to the admin side of Claude, and my manager asked me to "get provisioning working" for our team. What are my options, and which guide do I need?**

Provisioning for a Claude team can be set up with JIT or with SCIM, and one Claude Help Center article covers both: "Set up JIT or SCIM provisioning". You will find it in the collection "Identity management (SSO, JIT, SCIM)". Provisioning has its own article, separate from the one on single sign-on (SSO), so make sure that you open the right guide. Ahead of enabling either option, read "Important considerations before enabling single sign-on (SSO) and JIT/SCIM provisioning", which is in that collection too.